**Recording how the environment was configured**

A developer building a spreadsheet-reporting tool on Claude Managed Agents created its environment months ago with a command nobody saved. A teammate now asks which network settings it has and whether package managers are allowed.

Defining the environment as a file puts the answer in the repository. With `ant apply`, the command in Anthropic's `ant` CLI (2.18.0 or later) that syncs resource files to the platform, an environment is a YAML file holding the environment create body:

```yaml
# environments/cloud.yaml
name: summarizer-env
config: {type: cloud, networking: {type: limited, allow_package_managers: true}}
```

This example names the environment `summarizer-env`, gives it the config type `cloud`, and sets `limited` networking with `allow_package_managers: true`. To sync it:

```sh
ant apply environments/cloud.yaml
```

The command prints a plan, asks for confirmation, and records the environment's ID in `claude-lock.json`.